**Claude Enterprise inference hooks: all-or-nothing, or can enforcement be phased in?**

It can be phased in. Inference hooks send governed prompts to an AI security server, run by the organization or its security vendor, which returns an allow or deny verdict before inference starts; a denied request never reaches the model. Anthropic lists three controls for the rollout: shadow mode, a rollout percentage, and role exclusions. According to Anthropic, these let a Claude Enterprise organization turn enforcement on at its own pace, so enforcement does not have to begin everywhere in a single step.